A text-adventure game written in TypeScript switches from exploration to combat partway through a session. At each switch, the developer rewrites the standing instructions at the top of the request, and the cached start of the conversation stops being reused.

The Claude API offers mid-conversation system messages for operator instructions that arrive later, such as mode switches or injected state. On models that support them, the game appends an entry with `role: "system"` to `messages` and leaves the top-level `system` parameter unedited:

```typescript
messages: [
  ...history,
  { role: "user", content: userMessage },
  { role: "system", content: "Combat mode enabled." },
],
```

Prompt caching is a prefix match, so a change at the top invalidates everything after it. Appending preserves the cached prefix. The appended message also carries operator authority, meaning it comes from the app's operator and not the player. Unsupported models return a 400 error.